**I run meeting prep in Claude Cowork every single week, with a new Week-of folder each time. Do I need to restate my agenda format every time?**

No. For weekly use, create a project in Claude Cowork from the parent folder, the one that contains your weekly folders. If your weeks live at paths like `Planning / Week-of-2026-04-27`, the parent is `Planning`. With a project made from that folder, your agenda format and prep preferences stay attached from one week to the next. Each Week-of folder still holds that week's material: the week-ahead doc, the agendas for individual meetings and the notes you add along the way.